Widening a Claude Tag Bundle credential so that it matches requests it did not match earlier requires sending its secret with the change. Altering a setting in the credential's `auth` carries the same requirement. Both conditions apply to Update Bundle Credential, the endpoint in Anthropic's beta organization API that changes a credential of a Bundle.